**`toNodeHandler` and `createMcpHandler` with Express**

`toNodeHandler`, from `@modelcontextprotocol/node`, wraps the result of `createMcpHandler` so that an Express route can call it. Anthropic's TypeScript sample for Claude file uploads (`@modelcontextprotocol/server` 2.4.0, experimental MCP extension `io.modelcontextprotocol/files`) sets `responseMode: "json"`. Before the route, it applies `hostHeaderValidation` and `originValidation` from `@modelcontextprotocol/express`, then `signIn` on `/mcp`. `makeServer` returns the low-level `Server`, and `signIn` is developer-written middleware that checks tokens.

```ts
import { createMcpHandler } from "@modelcontextprotocol/server";
import { hostHeaderValidation, originValidation } from "@modelcontextprotocol/express";
import { toNodeHandler } from "@modelcontextprotocol/node";
import express from "express";

const HOSTS = ["mcp.example.com"];

const app = express();
app.use(hostHeaderValidation(HOSTS), originValidation(HOSTS));
app.use("/mcp", signIn);
const handler = toNodeHandler(createMcpHandler(makeServer, { responseMode: "json" }));
app.all("/mcp", (req, res) => handler(req, res, req.body));
app.listen(3000);
```